**Why merging a pull request or sending mail isn't covered by `"*"`**

Certain tools on the bundled MCP servers in Claude Desktop on third-party (3P) deployments stay outside even the broadest permission. Irreversible GitHub actions like merging a pull request, and Microsoft 365 tools that send mail, post in Teams, or create or change an event, are not included when an administrator allows `"*"`, although other write tools that ask by default are. A partial wildcard like `outlook_*` includes none of the write tools that ask by default. To let Claude use an excluded tool unprompted, list its exact name with `"allow"` in `toolPolicy`.